An applicant for a commercial service technician job lacked one certification. The owner, wanting to soften the blow, considers telling him the job went to someone more seasoned, which is not what happened.

Anthropic's Small Business plugin warns against this in its hiring-screener skill. An invented reason such as "We went with someone with more experience" is a lie the candidate may be able to check, and it is the kind that circulates. A true, specific reason is worth giving when it is genuinely useful and factual. The skill's example names the missing certification:

```
For what it's worth: the 608 Universal is the piece that ruled it out for
this role. If you get it, send me a note — we hire a couple of times a year.
```

The skill describes that as honest and actionable, and says it keeps a good person available.